**Post-incident review: a workflow run reported as failed while it was still working**

*System:* an internal job runner built on Claude Managed Agents (beta). The agent uses dynamic workflows: it writes a program that runs many agents, each in its own session thread, and one execution of that program is a workflow run.

*What happened.* An MCP server that the session depends on failed. The affected thread's stream received a `session.error`, and our runner marked the whole run as failed. The run kept going and later ended with `{"type": "completed"}`.

*Cause.* We treated `session.error` as a final event. It reports that something the session depends on has failed, such as the model, an MCP server, credentials, or billing, and it doesn't end a run by itself. The run ends with `program_error` only if the failure makes one of its threads fail and the workflow lets that end the run. This workflow didn't.

*Second defect found.* Our result parser raised an exception on any type it didn't know.

*Fixes.*

1. The runner takes a run's ending only from `result` on `workflow_run.status_ended`, the last of the run's events.
2. For the error form, it logs `message`, which is safe to log:

```json
{"type": "error", "error": {"type": "timeout_error", "message": "..."}}
```

3. An unrecognized `result.type` is recorded as a run that ended some other way.
4. An unrecognized `error.type` is recorded as an error.
5. A `completed` result no longer closes the ticket as a success. It means the workflow finished running, and work on its threads may still have failed, so the runner reads each thread's events.